Workout plans from a Claude-powered fitness app are tested on two groups of cases: a train split, whose failures an analyzer reads for ideas, and a test split kept apart for scoring. After a prompt edit aimed at several knee-injury cases, train improves nicely while test stays where it was.

Under `/claude-api hillclimb`, this pattern means the edit overfit: it suited the cases the analyzer read and did not carry over. The developer reverts it and attacks the problem from a different angle in the next round, since the result that counts is the test-set change versus the starting point.

Suppose a later edit makes things worse on train too. That round is also reverted, and before the next round starts, so that new changes are not piled onto a regression.